Claude Enterprise (claude.ai) organizations authenticate to the Admin API with an Enterprise Admin API key, which is created in claude.ai. Among the core Admin API resources, three apply to them: members, invites, and organization info (`/v1/organizations/me`). The core endpoints for workspaces and API keys are not among those three. These organizations can also call the Usage and Cost Analytics API, which is in beta and takes a key with the `read:analytics` scope.